**Q: I keep hearing about "Skills" for Claude. What are they actually for?**

A skill teaches Claude a specific workflow, tool, or process. It works like a playbook that Claude can reference whenever you need a particular type of help. Say your company formats its reports in a fixed way. A skill can capture that format so Claude follows it when you ask for a report. A skill could equally hold the way you normally clean and use data, or how you pull and analyze CRM data. In each case the skill records your approach, so Claude has your method to consult when that kind of task comes up.